**Leaving the old file process switched on**

For months, a ticket-resale platform answered Anthropic's notices about flagged messages by submitting a file. A developer has now automated the answers over HTTP and plans to keep the file step running as a backup during rollout.

Running both carries a risk. The notices are Safety Cases, and a response can reach Anthropic either as a file or through the Safety Cases API (beta, part of the Compliance API). Anthropic counts the first response, whichever route it takes. A response closes the Safety Case and can't be changed, so a file that lands first decides the outcome even if the API request holds the better-researched finding. A different valid response sent through the API to the closed case returns a 400 error with the code `case_closed`. The developer should assign each case to one route.